**Briefing: Jun Tsuji's Code with Claude session on the democratization of software development**

*Speaker and slot.* Jun Tsuji was billed as the closing speaker of Day 1 of a Code with Claude event, with a session on the democratization of software development.

*Central claim.* The session's description on claude.com says that the barrier to building software has fallen. It adds that the real constraint has shifted from one question to another: it used to be "can you code?" and it is now "can you put the problem into words?"

*Material the session drew on.* Two bodies of experience are named in the description:

- The global Built with Opus hackathon. Of its top five winners, the description reports, four weren't professional developers.
- The ways in which companies are adopting AI, both top-down and bottom-up.

*Topics for the close of the day.* The session was billed as ending Day 1 on two subjects. One was what the shift in who can build software means for Japan. The other was practical: how to get more involved in the Japanese Claude Community.

*How the parts connect.* The hackathon was global, while the conclusions that Tsuji was billed to draw concerned Japan. The hackathon result also bears on the central claim, since most of the top five places in that contest went to people who did not work as professional developers.